**`name` (Update Federation Rule)**

The `name` body parameter of the Claude API's Update Federation Rule endpoint replaces the slug identifier of a workload identity federation rule. A slug is made of lowercase letters, digits and hyphens, and its length runs from 1 to 255 characters. The value must be unique within the organization; a duplicate name returns 409.

```json
{
  "name": "prod-deploy-pipeline"
}
```